**Q: The math-olympiad skill's verifier patterns are numbered 4, 5, 6, 10, 17 and so on. I assume the list is a selection from something bigger?**

Yes. The file verifier_patterns.md, in the math-olympiad plugin of Anthropic's claude-plugins-official repository, says its patterns come from a set of 59 drawn from real research sessions. The olympiad subset keeps 13 of them. What those 13 have in common, the file says, is that they "need no grep/fetch/compute". That fits the intended reader, a verifier with no tools that checks a candidate proof by reasoning alone.